The on-call runbook at an online tutoring company includes a step for investigating student complaints: take a message ID and look it up with the admin command-line tool that has sat on the operations machine since the first install. The night after the server upgrade, an engineer runs `find-message` as usual and it fails.

This is a known change when moving self-hosted Claude Managed Agents from 0.18.0 to 0.20.0. The old admin CLI's `find-message` command fails against the new release. The tool to use is `cma-server-admin` from the new release's archive, the `.tar.gz` file that the team extracted for the upgrade.

The team should put that copy of `cma-server-admin` on the operations machine and revise the runbook, along with any scripts that still call the old CLI for message lookups.